**I'd like to try a Mythos model for a batch job. Can any Claude API account just use it, or do I have to sign up for something?**

You have to apply. Claude Mythos 5.2, Claude Mythos 5.1 and Claude Mythos 5 have limited availability, meaning that only organizations verified through Anthropic's verification programs can use them. The Cyber Verification Program is one such program. To request access, apply to whichever program covers your use case.

All three models do have prices on the Message Batches API, Anthropic's asynchronous bulk interface for Messages requests: Mythos 5.2 is $4 input and $20 output per million tokens, while Mythos 5.1 and Mythos 5 are $5 and $25. Those rates matter once your organization has been verified.